**Claude and human agents compared: five indicators for automating support**

Five conditions signal that portions of a customer support process should be automated with a large language model (LLM) such as Claude. Each one rests on a contrast between what Claude does and what a human-staffed team faces.

| Indicator | Claude | Effect on, or limit of, human staffing |
|---|---|---|
| High volume of repetitive queries | Handles a large number of similar questions efficiently | Agents are freed for more complex issues |
| Need for quick information synthesis | Quickly retrieves, processes and combines information from vast knowledge bases | Agents might need time to research or consult multiple sources |
| 24/7 availability requirement | Provides support at all hours without fatigue | Continuous coverage can be costly and challenging to staff |
| Rapid scaling during peak periods | Handles sudden increases in query volume | No additional staff need to be hired and trained for the spike |
| Consistent brand voice | Can be instructed to represent the brand's tone and values consistently | Agents might vary in communication style |

The first row describes a division of labor. When Claude takes the similar, recurring questions, human agents remain part of the operation and spend their time on harder cases. The second row concerns speed across many sources of information.

Rows three and four both concern capacity, one across the clock and the other across surges in demand. A support desk that receives questions at three in the morning meets the availability indicator, and one whose queue suddenly fills meets the scaling indicator.

The last row depends on the developer. Consistency of tone and values comes from instructing Claude to represent them.